Hannah plans software budgets at a publishing house. To gauge demand for Claude, she has been tallying by hand the emails in which staff ask for a better seat or a higher limit, and she knows the tally misses people.

A developer on her team can pull these requests from the Compliance API. Its activity feed logs `admin_request_created` when an organization member creates an admin request: a seat upgrade, role upgrade, limit increase, request to join the organization, or end-user invite.

```http
GET /v1/compliance/activities?activity_types[]=admin_request_created
```

Each record carries a `request_type` string, so the developer can group requests by kind, and use the optional `created_at` timestamp to group them by month. The results cover the authenticated tenant: the caller's parent organization or, for an organization with no parent, the organization itself.